Thinking titles are meant to be shown, not parsed. They are short status lines that the Claude Messages API streams in beta while Claude thinks, and three things about them can change: their wording, their number and their language. Code that extracts meaning from a title's text, or that counts titles to work out a step number, depends on properties that aren't stable.